Test files in Aiko's repository are spread across dozens of folders. She has been pasting the same paragraph of testing conventions into an instruction file in each folder, and the copies no longer agree with each other.

A path-scoped rule in Claude Code fits better. It is an instruction file in `.claude/rules/`, inside the central `.claude/` folder at the repository root, and it carries a `paths:` glob that says which files it applies to. Claude Code loads the rule on demand, such as when Claude uses the Read, Write, or Edit tool on a file that matches the glob.

Aiko writes the conventions once and sets the glob to match her test files. Choose a path-scoped rule over a per-directory `CLAUDE.md` (a file kept beside the code) when one rule covers many scattered paths, as hers does, or when you want every convention in one place.